**I filtered Claude's Usage and Cost Analytics API by model and matched nothing, with no error. Do I have to group by model before the filter works?**

Grouping isn't required. Filters in this beta API work whether or not you use `group_by[]`, and most of the dimensions available for grouping have a matching list filter, such as `models[]` for `model`.

Check the spelling of the model name first. A misspelled model name simply matches nothing, and the API returns no error to warn you. To see how model names appear in your data, run the same date range with `group_by[]=model` and no model filter, then copy the value from `group.model` into `models[]`.